**Can any admin key break Claude spend down by child organization? Mine errors out, and so does `rbac_group_id`.**

No. In the beta Usage and Cost Analytics API, the `organization_id` dimension returns an error for any caller except a parent organization's key. The same goes for its filter, `organization_ids`, which curl writes as `organization_ids[]`. To report across a parent organization's child organizations, use a key with the `read:analytics` scope that was created at the parent organization level.

Your second error has a separate cause. The `rbac_group_id` dimension returns an error when teams aren't available to your organization. Both dimensions are exceptions to the usual behavior, where a dimension that doesn't apply is simply `null` on every row.